**Prerequisites of "Claude Skills for financial applications"**

"Claude Skills for financial applications", the Claude Cookbook notebook of October 15, 2025, has three requirements before its Python code can run. An Anthropic API key must be configured, the Anthropic SDK must be version 2.0.0 or later, and a virtual environment must be activated. The SDK is installed with this command:

```bash
pip install -r requirements.txt
```

The notebook also assumes that Notebook 1, "Introduction to Skills", has been completed first.